To price its plans, a knitting-pattern generator measures the length of each finished pattern and treats that as the cost of a request. After the developer turned on thinking for `claude-sonnet-5-5`, so that Claude works out stitch counts before writing, this home-made meter began reading low.

The meter ignores the reasoning. On the Claude API, thinking tokens are billed, and the response reports them, so cost tracking should record the reported figures and stop inferring them from visible text. The contents of a `thinking` block aren't a reliable measure either, because a block can have an empty `thinking` string:

```json
{ "type": "thinking", "thinking": "", "signature": "EqMBCkYICxIM..." }
```

If the generator later calls tools, such as a yarn-weight lookup, one more charge applies: thinking from earlier requests of the same turn stays in the context on every model and is billed as input.